**Q: Color rules in /create-viz?**

A: Anthropic's Data Analyst plugin gives four pieces of color guidance in the design step of its create-viz skill. The palette should be consistent and colorblind-friendly. Color should be used meaningfully, not decoratively. The key data point or trend should be highlighted with a contrasting color. Less important reference data should be greyed out. On a line chart of monthly revenue, for instance, following these rules would mean drawing the trend you want readers to notice in a contrasting color and rendering any reference series in grey.